Procurement at a city library system has settled on Microsoft Foundry as the way to get Claude, so the C# prototype that recommends books to readers has to change how it connects. The prototype used `AnthropicClient` from the `Anthropic` package. For Foundry, the Anthropic C# SDK ships a separate NuGet package, `Anthropic.Foundry`, with its own class, `AnthropicFoundryClient`. That client needs credentials, and there are two ways to provide them. One is `DefaultAnthropicFoundryCredentials.FromEnv()`, and the other is passing explicit credentials. The developer adds the package and then creates the Foundry client with whichever option suits the library's deployment.

```bash
dotnet add package Anthropic.Foundry
```